A pilot project at a university lab has ended, and the research computing administrator wants to get rid of the spending cap he created for it. He keeps his organization scripts in Go and has the cap's ID saved in his notes.

The Anthropic Go SDK removes a spend limit with the beta method `client.Beta.Organization.SpendLimits.Delete`. Its arguments are a context and the spend limit ID as a string, with no params struct. The request is DELETE /v1/organizations/spend_limits/{spend_limit_id}.

```go
// client: the SDK client; ctx: a context.Context
// spendLimitID: string
res, err := client.Beta.Organization.SpendLimits.Delete(ctx, spendLimitID)
if err != nil {
	return err
}
```

The return values are `(*anthropic.BetaOrganizationSpendLimitDeleteResponse, error)`. This differs from `SpendLimits.Get` and `SpendLimits.Set`, which return a `*anthropic.BetaSpendLimit`, so `res` cannot be assigned to a variable of that type.